While cleaning up configuration for a ski-resort booking chatbot, a developer finds a header value with an August date that is attached to every request configuring where Claude's traces are sent. Nobody remembers whether it can go.

That value is `telemetry-destinations-2026-08-11`, the beta header for the telemetry destinations API. The API manages destinations for OpenTelemetry export, the Claude Platform feature that sends spans for API requests to a collector the organization chooses.

On December 16, 2026, OpenTelemetry export left beta, and the telemetry destinations API stopped requiring that header. The developer can send destination requests without `telemetry-destinations-2026-08-11`. Anthropic published steps for migrating from the beta, and the developer should follow them when removing the header from the chatbot's setup code.